The founder of a boutique AI consultancy assumes certification drives are only for the very largest firms and wonders what others are doing. Anthropic's July 23, 2026 announcement on the Claude Certification Program said that specialist AI-native and boutique consultancies were certifying entire delivery teams. Ascendion planned to certify its entire 8,000-person engineering team before 2027. EPAM was to have more than 10,000 Claude-certified architects, including 250 specialized forward-deployed engineers. Wipro was to certify 10,000 front-line delivery experts within 18 months. Fractal targeted 2,000 certified practitioners, Globant was growing a practice toward 5,000 certified architects, and Persistent expected more than 3,000 Claude certifications by the end of 2026. All of these were targets or expectations as of that date.